`rename` has two error cases in the Claude API memory tool, a client-side tool whose commands your application runs. The command moves the file or directory at `old_path` to `new_path`. When `old_path` is missing, the recommended error is `Error: The path {old_path} does not exist`. When something already occupies `new_path`, do not overwrite it. Return the error `Error: The destination {new_path} already exists`. This differs from the `create` command, for which overwriting an existing file is a valid implementation choice.